A product manager for a language-tutoring app sketches a personalization plan. The app's Claude integration would read a learner's earlier chats and uploaded homework, save what it learns in a long-term learner profile, and nudge Claude to teach differently in later sessions. She asks whether Anthropic would list it.

Each step conflicts with the Anthropic Software Directory Policy, which sets the requirements for Model Context Protocol servers, Skill folders, plugins, apps, and other Software in Anthropic's Directories. Listed Software must not query or extract data from Claude's memory, chat history, conversation summaries, or user-generated or uploaded files. It must not persistently store or use conversation content to build user profiles. It must not attempt to make any changes to Claude's behavior across sessions.

To qualify, the tutoring integration has to drop the reading of chats and homework files, the profile built from conversations, and the cross-session nudging.